**manualUnmatchSubtransactions**

`manualUnmatchSubtransactions` is a TRES mutation included among the verified operations of the `tres-invoice-bill-matching` skill, which belongs to the TRES Finance plugin for Claude Code. Its job is to undo a match, meaning a link between a ledger sub-transaction and an invoice or bill in the connected ERP accounting system. The skill uses it on the user's request. Like every mutation in the skill, it is not to be run without an explicit "yes" from the user.